Run with neither `--close` nor `--accept`, the `/gaps` skill in Anthropic's regulatory-legal plugin (Regulatory Counsel, claude-for-legal repository) produces a report. After reading the gap tracker file, Claude is told to report the open gaps, the ones flagged and not yet closed, by age and by materiality. Reporting is the skill's default, used whenever no gap is being closed or risk-accepted.

```
/gaps
```